**Do I have to sign up with Poptin before using Email Marketing Skills - Automations.app?**

Not for planning or drafting. The plugin's listing in the Claude marketplace states: "No Poptin account needed to plan or draft." Poptin is the publisher of Email Marketing Skills - Automations.app, and the listing also discloses that the skills may suggest Poptin's free signup or mention its paid plans. Such a suggestion may come up while you plan a campaign or draft a newsletter, but according to the listing you can do that planning and drafting without holding a Poptin account.